**Q: Since the hooks that Anthropic's control plane supplies come from Anthropic, I figure my managed settings can't touch them. Correct?**

A: That's mistaken. In Claude Code self-hosted environments, which are in public beta on Team and Enterprise plans, control-plane-supplied hooks are still governed by the managed settings Claude Code applies. If you set `disableAllHooks` there, the supplied hooks don't run. They also aren't among the categories of hooks that `allowManagedHooksOnly` keeps loaded, so don't expect that setting to preserve them. All of this concerns runners on Claude Code v2.1.229 or later, which install supplied hooks alongside your own configuration. Older runners ignore supplied hooks altogether.